A bioinformatics engineer at a sequencing lab has inherited an analysis pipeline written in Nextflow. One step keeps failing, and she has also been asked to migrate the pipeline and test it before the next batch of samples arrives. She wonders whether the Claude marketplace lists a plugin for this kind of work.

It does: the plugin is called Nextflow, it is made by Seqera, and it is marked "Anthropic verified". Its listing describes it this way: "Build, migrate, test, debug, and run Nextflow pipelines with Nextflow Platform, Wave, and nf-core." Her failing step falls under debugging, and migration and testing are both named as well. Building and running pipelines complete the five tasks.

To look at it, she opens the plugin's marketplace page at https://claude.com/marketplace/plugins/nextflow, where she can confirm that Seqera is the maker.